# On-call runbook: a Managed Agents tool call is waiting for approval

**Applies to:** Claude Managed Agents sessions created over raw HTTP under the beta header `anthropic-beta: managed-agents-2026-04-01`.

**Why a call can wait.** Our agents carry this entry in their `tools` array. It applies the `auto` permission policy as the toolset default and switches off both web tools.

```json
{
  "type": "agent_toolset_20260401",
  "default_config": { "permission_policy": { "type": "auto" } },
  "configs": [
    { "name": "web_fetch", "enabled": false },
    { "name": "web_search", "enabled": false }
  ]
}
```

The name `auto` is easy to read as "nothing ever stops". Under this policy a tool call can still pause until it is approved.

**Step 1: get the session ID.** Our launcher posts three fields to `https://api.anthropic.com/v1/sessions`: the agent, the environment and the `async_tools` setting.

```json
{
  "agent": { "type": "agent", "id": "agent_abc123", "version": 1 },
  "environment_id": "env_abc123",
  "async_tools": { "type": "enabled" }
}
```

The `id` in the response, such as `sesn_abc123`, identifies the session.

**Step 2: open the trace.** Append that ID to `https://platform.claude.com/workspaces/default/agents/sessions/`, which gives `https://platform.claude.com/workspaces/default/agents/sessions/sesn_abc123`. The word `default` is right only for an API key in the Default workspace. If the key belongs to a different workspace, put that workspace's ID in its place.

**Step 3: answer the paused call.** The two answers are `allow` and `deny`. When nobody is watching the run, the answer is `deny`.

**Prohibited shortcut.** Do not clear a backlog by answering `allow` to every paused call, whether by hand or with a loop. Blanket approval is never the correct handling, even on a night with many pauses.